`is_error` is a flag on a `tool_result` block in the Claude API that marks a tool run as failed. When a tool raises an error, the code sends the error message as the content with `is_error: true` instead of crashing. Claude can then retry with corrected input, ask the user for clarification, or explain the limitation. In this Python SDK example, `block` is a `tool_use` block and `run_tool` is the developer's own function:

```python
try:
    result = run_tool(block.name, block.input)
    tool_results.append({
        "type": "tool_result",
        "tool_use_id": block.id,
        "content": json.dumps(result),
    })
except Exception as exc:
    tool_results.append({
        "type": "tool_result",
        "tool_use_id": block.id,
        "content": str(exc),
        "is_error": True,
    })
```